**Q: Claude Code usage analytics vanished after we applied the HIPAA configuration. Any other way to see usage?**

Use the reports in the terminal. On a HIPAA-ready Claude Enterprise plan, Claude Code usage analytics is not available while the HIPAA configuration is applied to Claude Code (local mode). Three usage reports still run in the terminal:

```
/usage
/stats
/insights
```

All three are available under the configuration, and all three are covered under Anthropic's Business Associate Agreement (BAA).